`Tool::for_type::<T>(name)` creates a tool whose input is described by a Rust type in the Anthropic Rust SDK (beta). The struct derives `serde::Deserialize` and `schemars::JsonSchema`, and the `schemars` crate derives the JSON schema from the type and its doc comments. `description()` sets the tool's description, and `add_tool()` on `MessageCreateParams::builder()` attaches the tool to a request.

```rust
// cargo add anthropic schemars serde --features anthropic/schemars,serde/derive
#[derive(serde::Deserialize, schemars::JsonSchema)]
struct GetWeather {
    /// The city to look up
    city: String,
}

let tool = Tool::for_type::<GetWeather>("get_weather").description("Get the weather in a city");
let question = MessageParam::user("What's the weather in Paris?");
let mut params = MessageCreateParams::builder()
    .model(Model::ClaudeOpus5_6)
    .max_tokens(1024)
    .add_tool(tool)
    .messages([question])
    .build();
```